A product manager for a hiking-gear advisor found the spot in the Claude Console for approving outdoor review sites, but is still hunting for a way to shorten the pages the agent reads and to favor US search results.

For an agent in Claude Managed Agents (beta header `managed-agents-2026-04-01`), the Console splits these settings between two places. Allowed or blocked domains are set on the agent form, in the `web_search` and `web_fetch` rows of the **Built-in tools** card. The other two settings are edited in the **Raw** view of the agent's configuration: `max_content_tokens`, which caps fetched content for `web_fetch`, and `user_location`, which localizes `web_search` results. The toolset's `configs` entries have this shape:

```json
[
  {
    "name": "web_search",
    "user_location": {"type": "approximate", "country": "US", "timezone": "America/Los_Angeles"}
  },
  {"name": "web_fetch", "max_content_tokens": 50000}
]
```